**When a Managed Agents client on Amazon Bedrock has to wait before running a custom tool**

Sometimes the only signal that permits running a custom tool is the call's id showing up in `stop_reason.event_ids` on a `session.status_idle` event. The wait may be long, and if the id is never listed, the tool is never run. The reason is that the server might have refused the call without showing a decision. In the beta Managed Agents sessions API, this is the situation of an `agent.custom_tool_use` event from which `evaluated_permission` is absent.